**Q: I keep seeing "Claude Startup Webinars" mentioned. What is that, and who is it meant for?**

Claude Startup Webinars is a series of live sessions for members of Claude Startups. It runs on a monthly schedule: once a month, the Anthropic team and partners go deep on a topic that startups are working through. Anthropic gives the range of subjects as running "from evals to keeping costs in check." The presenters therefore include partners as well as people from Anthropic. The series has its own page among the webinar series in Claude Resources on claude.com.